Picture an agent in Claude Managed Agents (beta) that tries to start an eleventh dynamic workflow run while ten are still open and the default limit of 10 applies. The server refuses the start. There is no new run to identify, so the client sees a `workflow_run.error` event whose `workflow_run_id` is `null`. That event is the only place where this refusal's `error.type` appears, and the value is `max_workflow_runs_error`.